**Q: If a participant's existing illness gets worse during the trial, that counts as an adverse event in protocols from Anthropic's clinical-trial-protocol skill, correct?**

Correct. The skill treats worsening of a pre-existing condition as an adverse event (AE). In protocol Section 8.3.1 it gives the ICH-GCP (Good Clinical Practice) definition: any untoward medical occurrence in a participant administered a pharmaceutical product or medical device, whether or not related to treatment. That includes unfavorable signs, symptoms or disease temporally associated with use of the intervention. The skill also has Claude list 5-10 anticipated AEs for the intervention and specify how to distinguish AEs from expected disease symptoms.